The write access list of a Claude Tag Bundle is `repositories` (`Repositories` in C# and Go), and it accepts every repository entry form: `owner/repo`, `owner/*`, `host/owner/repo`, and `host/owner/*`. Here `owner` stands for a GitHub organization. The `host` part stands for a GitHub Enterprise host and is never `github.com`. The field belongs to the Claude Tag API, in beta for Claude Enterprise organizations only.